**Hookify's console.log example rule: which settings go at the top of the file?**

Five fields make up the YAML frontmatter, the block of settings between the two `---` lines at the start of the markdown file. In the hookify plugin's example rule, found at `plugins/hookify/examples/console-log-warning.local.md` in the anthropics/claude-plugins-official repository, the block reads:

```yaml
---
name: warn-console-log
enabled: true
event: file
pattern: console\.log\(
action: warn
---
```

The rule is called `warn-console-log`, and it is switched on with `enabled: true`. Its `event` is set to `file`, its `pattern` is the regular expression `console\.log\(`, and its `action` is `warn`. The example's frontmatter contains no other fields.